A self-hosted Claude Managed Agents server can have no direct connection to Anthropic while Anthropic still operates the model and processes its calls. This is the situation when Microsoft Foundry is configured as the inference provider, the service that answers the server's model calls. The network destination is Microsoft Foundry, yet the processing of each call remains with Anthropic.